Restricting a tool parameter to a fixed set of values, giving it a fallback and documenting it takes one TypeScript enum and a short chain in Zod, the runtime validation library. For projects already on v1 of `@modelcontextprotocol/sdk`, the Node/TypeScript MCP server guide in the mcp-builder skill (anthropics/skills) sets the fallback with `.default(...)` and the description with `.describe(...)`, both chained after the enum is handed to `z.nativeEnum(...)`.

```typescript
enum ResponseFormat {
  MARKDOWN = "markdown",
  JSON = "json"
}

z.nativeEnum(ResponseFormat)
  .default(ResponseFormat.MARKDOWN)
  .describe("Output format")
```